**Can a high email-open count mislead lead scoring? I suspect old opens are being counted along with new ones.**

Your suspicion matches a warning in the lead-triage skill of Anthropic's Small Business plugin. Its gotchas file says that the `hs_email_open` field is cumulative, so opens from a year-old campaign make a cold lead look hot and inflate its engagement score. The file illustrates the failure this way:

```
Lead has 20 opens (all 11 months ago). Scores 25/25 on engagement.
Appears as #1. Owner calls; lead has no memory of the brand.
```

In that example the lead earns full engagement marks and the top spot on the list, even though every one of its opens is nearly a year old.